Anthropic's Enterprise AI Transformation Guide offers two examples of a first AI pilot. One is building an internal chatbot, which might answer common IT and support questions and reduce help desk burden. The other is deploying a coding agent like Claude Code, which could accelerate software development while improving code quality across multiple business units.